Kwame owns the brand system at a regional bank, and he revises the guidelines several times a year. A colleague who only needed a few on-brand flyers could treat the setup as a one-off job, but Kwame will be coming back to these files with every revision.

For the person who maintains the brand system, the recommended step in Claude Cowork is to create a project from the folder that holds the brand files. Kwame first gathers the guidelines PDF, the voice and tone doc and the tokens JSON in one folder on his machine and gives Claude access to it in the Claude desktop app. He then creates a project from that folder so that updates to the guidelines flow through. The brand skill definition, such as /on-brand, is written back to the same folder.